# Runbook: preparing an overnight job for Claude Fable 5.2 agents

A data-cleanup job will run while the team sleeps, with Claude Fable 5.2 directing several agents. This fits the model: it performs well on long-running asynchronous tasks, and Anthropic recommends it for work where nobody needs frequent updates. Complete these steps before starting a new conversation.

1. **Confirm the subagent model.** Claude Fable 5.2 worked well for early testers as planner and orchestrator of other models, and parallel work can finish sooner when delegated. Subagents, the helpers it delegates to, may account for much of the session's cost, so look up which model they default to.

2. **Check earlier runs for needless approval requests.** Cautious instructions left in memory, notes and instruction files by past sessions can cause them. Multi-agent work is where Anthropic's early testing mostly saw the problem.

3. **If you find them, clear the outdated instructions.** Delete notes that no longer apply, such as "never retry". List the routine steps that need no approval, because a general request to act more freely is too vague. Drop or tighten unneeded halts like "stop and review at the first error". Write exceptions out explicitly.

4. **Leave your confirmation step in place** for anything risky or irreversible.

5. **Decide whether anyone will look in.** If an on-call engineer wants status lines and the harness can't append a reminder, or the platform has no mid-conversation system messages, add this to the system prompt:

```text
Every few tool calls, give the user a one-line update on where things stand.
```

On workflow automation tasks in Anthropic's testing, the sentence eliminated most long silences. Tell the engineer that gaps are normal. Claude Fable 5.2 can go several tool calls without an update even when a harness reminder is paired with prompt text requesting an opening line and recap.